**Q: I don't use Gusto or DocuSign. Am I right that the business-pulse skill in Anthropic's Small Business plugin just leaves those parts out instead of showing me empty headings?**

Yes, that's how it is written. A group of sections in the business-pulse report appears only when the matching connector is available, and each one is omitted entirely when it is not. The group covers Commerce (Shopify), Fulfillment (Square), Payroll (Gusto), Ads (TikTok Ads), Card spend (Ramp / Expensify), Signatures (DocuSign), internal signals from RingEx Chat, and Customer Support (Zoho Desk). Without Gusto and DocuSign connected, your report has no Payroll or Signatures section at all.